**A link is a link, so I assumed HubSpot uses one association type ID for contact-to-company and company-to-contact alike. Can I reuse the number I remember?**

That assumption is mistaken. HubSpot's built-in association type IDs are directional, so `contact_to_company` differs from `company_to_contact`. Relying on memory is also risky. The HubSpot plugin's API reference in anthropics/claude-tag-plugins warns that a stale or misremembered ID silently links the wrong records, and that an account may define custom labels beyond the built-in list. Its advice, when in doubt, is to discover the IDs live:

```
GET /crm/v4/associations/{from}/{to}/labels
```

This call returns the type IDs and labels between the two object types.